**Keeping subagent text apart from session instructions**

Text returned by a subagent should not be able to pose as the instructions of the Claude Code session. On September 18, 2026, version 2.1.277 addressed this by changing how the main agent received such results. Two markers were used together: the result was indented, and above it stood a header labeling it as subagent output.